The report-pack skill, part of Anthropic's Small Business plugin in the anthropics/knowledge-work-plugins repository, delivers an owner's recurring report pack. It tells Claude to check the saved report definition first, and to do so on every run. A saved definition is the stored spec that the `report-builder` skill keeps for a pack the owner has already described. When that definition exists, Claude is told not to re-interview the owner about the pack, and the report reruns from what was saved.